Lena runs a small translation agency whose staff live in four time zones. A morning call never suits everyone, and she wants people to report their progress in writing when their own day starts. Her team already chats in Slack, and she uses Claude for much of her planning.

Geekbot is listed in the Claude marketplace at claude.com/marketplace/plugins/geekbot, under the tagline "Run standups and polls". A standup is a short, regular team update, and an async one doesn't require people to be present at the same moment. The listing says Geekbot lets users run async standups, team updates, check-ins, polls and surveys, and get progress summaries in Slack and Microsoft Teams. Lena can open that page and select "Add to Claude". Connecting Geekbot to Claude requires a Geekbot paid plan.